`message.content` holds the reply to a basic Claude API request made with the Anthropic TypeScript SDK. It is a set of blocks, each with a `type`. Code iterates over them and reads `block.text` from those whose type is `"text"`. In this example, the request passes `max_tokens`, `messages` and `model`:

```typescript
const client = new Anthropic();

const message = await client.messages.create({
  max_tokens: 1024,
  messages: [{ role: "user", content: "Hello, Claude" }],
  model: "claude-opus-5-6"
});

for (const block of message.content) {
  if (block.type === "text") {
    console.log(block.text);
  }
}
```